Merely warning that a stoppage might have been counted twice hands the reconciliation work to whoever reads the production report. To avoid that, Claude must state both the match rule and the result when it joins a diagnosis to a manufacturing execution system (MES) downtime row. The required wording is "counted once." together with "Matched the diagnosis record to MES row <asset, started_at> on asset plus start time". Both lines are mandated by `breakdown-to-next-report`, a skill in Anthropic's Claude for Manufacturing plugin.